**Q: Test this connection says the server is "not included," and I can't find it under Add server either. Is my config broken?**

Those symptoms point to an old app version. The built-in MCP servers in Claude Desktop on third-party (3P) deployments are versioned with the app, so each one requires a Claude Desktop version that includes it. On an older version, three things happen: the server is missing from the **Add server** menu, **Test this connection** reports that it is not included, and a `managedMcpServers` entry that you deployed for it is dropped. The fix is to upgrade Claude Desktop on the affected device.